# Which delete request fits your platform: memory stores on the Claude API, AWS and Google Cloud

The beta Delete a Memory Store call has a documented curl form for each of three platforms. All three are irreversible and erase the store's memories and memory versions along with the store. They differ in host and in authentication, so pick by where you reach Claude.

**You call the Claude API with an API key.** The key travels as a bearer token.

```bash
curl https://api.anthropic.com/v1/memory_stores/$MEMORY_STORE_ID \
    -X DELETE \
    -H 'anthropic-version: 2026-10-21' \
    -H 'anthropic-beta: agent-memory-2026-07-22' \
    -H "Authorization: Bearer $ANTHROPIC_API_KEY"
```

**You use Claude Platform on AWS.** The request is signed with AWS SigV4 and adds the `x-amz-security-token` and `anthropic-workspace-id` headers. The region appears in both the host and the signing string.

```bash
curl https://aws-external-anthropic.$AWS_REGION.api.aws/v1/memory_stores/$MEMORY_STORE_ID \
    -X DELETE \
    -H 'anthropic-version: 2026-10-21' \
    -H 'anthropic-beta: agent-memory-2026-07-22' \
    --aws-sigv4 "aws:amz:$AWS_REGION:aws-external-anthropic" \
    --user "$AWS_ACCESS_KEY_ID:$AWS_SECRET_ACCESS_KEY" \
    -H "x-amz-security-token: $AWS_SESSION_TOKEN" \
    -H "anthropic-workspace-id: $ANTHROPIC_AWS_WORKSPACE_ID"
```

**You use Google Cloud (Anthropic managed).** The bearer token comes from `gcloud auth application-default print-access-token`, and the project and workspace ID are part of the URL path.

```bash
curl https://claude.googleapis.com/v1/projects/$ANTHROPIC_GOOGLE_CLOUD_PROJECT/locations/global/workspaces/$ANTHROPIC_GOOGLE_CLOUD_WORKSPACE_ID/invoke/v1/memory_stores/$MEMORY_STORE_ID \
    -X DELETE \
    -H 'anthropic-version: 2026-10-21' \
    -H 'anthropic-beta: agent-memory-2026-07-22' \
    -H "Authorization: Bearer $(gcloud auth application-default print-access-token)"
```

The workspace is a quick way to tell the forms apart: the AWS command names it in a header, the Google Cloud command names it in the path, and the Claude API command shown here leaves it out.